Wanting to reread the agent's opening plan, a developer of a genealogy-charting tool paged back through the transcript in her terminal. Now the screen stays put while the agent works, and she is considering disconnecting and reconnecting to get the live feed back.

A reconnect is unnecessary. In the terminal view of `ant beta:sessions connect` (`ant` CLI 1.32.0 or later), scrolling up pauses the following of new activity in the Claude Managed Agents session. Pressing End resumes it.

The keys involved are few. Page Up and Page Down move backward and forward through the transcript, and End returns the view to following the session live. She can read the early messages for as long as she likes and then press End to pick up the agent's latest messages and tool calls.